**Secret manager in self-hosted Claude Managed Agents**

A secret manager is an optional service that you can configure for the self-hosted Claude Managed Agents server. Once it is configured, the server keeps the secret of each new vault credential in the secret manager instead of in the server's database. The change applies only to new credentials. Secrets that the server stored before that point stay in the database.